Plan reviewer, the `claude-opus-5` agent in the road trip planner quickstart (anthropics/claude-quickstarts), has a deny-by-default toolset:

```yaml
tools:
  - type: agent_toolset_20260401
    default_config:
      enabled: false
```

The README gives two reasons. It is a security boundary, because a poisoned draft has no tool to reach. It also keeps the review fast, because the reviewer judges the draft text alone. The critique still routes back to the planner, since agent-to-agent messaging in Claude Managed Agents is platform machinery and not a tool.